A newly promoted engineering director wants to hear how other technical leaders are reorganizing their teams around AI, in their own words and at length. Office Hours with Boris Cherny fits that need. In this interview series, Boris Cherny, creator of Claude Code at Anthropic, talks with technical leaders about what is changing for their teams: how they build with Claude Code, organization design, and the shifting workflows that come with it.

The Ramp episode is titled "Building for the model that doesn't exist yet." Cherny's guests were Ramp's Chief Technology Officer, Rahul Sengottuvelu, and Staff Software Engineer Austin Ray. They discussed treating agents like coworkers, loops versus dynamic workflows, and why they refuse to build for the model that exists today. The full transcript appears as a customer Q&A on claude.com.